Version history and Undo both cover changes made by Claude for Google Workspace, the beta sidebar for Google Docs, Sheets, and Slides, because every Claude edit is a normal edit in the file's history. Use Undo to reverse the most recent change. To restore an earlier version of the file, go to File, Version history, See version history.